**When live text stops short of the final message**

A preview built from streamed deltas in Claude Managed Agents (beta header `managed-agents-2026-04-01`) can end before the message does, since the service may drop deltas under load. Whatever did arrive still matches the beginning of the finished text, so a client needs no merge or diff logic. Once the buffered `agent.message` event lands, swap it in for the preview in a single step. The Python SDK helper `accumulate_managed_agents_event`, imported from `anthropic.lib.sessions`, performs that replacement; run one accumulator per stream connection.